An agent that gathers background for a gardening magazine may roam the web, but the editor, Lucía, wants one advertising site kept out of its reach.

Her developer manages the agent through the Anthropic Terraform provider's `anthropic_beta_agent` resource. On the `web_fetch` entry under `tools.agent_toolset_20260401.configs`, the `blocked_domains` attribute (List of String) makes the tool never fetch a URL whose host is one of the listed domains or a subdomain of one.

```terraform
configs = [{
  web_fetch = { blocked_domains = ["ads.example.com"] }
}]
```

Entries are plain hostnames such as "ads.example.com", with no scheme, port or path, and the limit is 64. If Lucía later drops the restriction, the developer removes the field, because an empty list is rejected. `blocked_domains` cannot be combined with `allowed_domains`, which does the opposite job of naming the only hosts that may be fetched.